At a logistics firm, a security analyst pastes Claude Enterprise spending figures into a spreadsheet each month and tracks admin changes in a second file. Her team already works in Splunk all day, so both files duplicate a tool they have.

Splunk, a Cisco Company, has an integration built for this. It ingests Claude Enterprise audit, usage, cost, and spend-limit data through the Claude Compliance API, which gives security platforms access to Claude activity, and through related Claude APIs. The events arrive CIM-normalized, with ready-made detections and dashboards for security auditing, governance, and usage and spend analytics.

To start, the organization's Primary Owner enables the Compliance API under Organization settings > API, which no other role can do. An access key is created on the same page with "+Create key" under Keys. The analyst then follows the Splunk setup guide.